Two jobs run through the Claude API at a regional food bank. The first turns donation emails into JSON records that must match a fixed schema before they enter the inventory database. The second writes a volunteer briefing with headings and a loose layout that no schema describes well. The developer wonders whether one method should cover both.

The deciding question is how much flexibility each job needs. For JSON that follows a schema, Claude Platform offers structured outputs, on models that support it, and the donation records belong there. Prompting techniques fit the cases that need more flexibility than a schema allows, so the briefing gets a custom template in its prompt:

```text
Structure the briefing like this:

TODAY: one-line overview
STATIONS: station name, then a short note
REMINDERS: list
```

Examples of good briefings can be added to the prompt to constrain the output further.